Users who want their own entry to appear in Claude Code's `/model` picker have been able to add one through the environment since version 2.1.78. For display purposes they may also set variables ending in `_NAME` and `_DESCRIPTION`, though both are optional. The base variable that creates the custom entry is `ANTHROPIC_CUSTOM_MODEL_OPTION`.